A wrong age reported to the Claude mobile app cannot be fixed by the company that makes Claude. The age comes from the user's app store account information, managed through their Google account or Apple Account, and any correction has to be pursued with the support team for the device. That app store information is out of reach for Anthropic, which can neither access nor edit it.